**Q: Can my MCP server accept any valid token a client hands it and just pass it along?**

No on both counts. The Model Context Protocol (MCP) authorization specification, version 2026-07-28, says that MCP servers MUST validate that the tokens presented to them were specifically issued for their use. This check is called token audience validation: the audience is the party that a token was issued for, and your server has to confirm that it is that party. A token that was issued for some other service fails this check. Passing the token along, known as token passthrough, is explicitly forbidden. MCP's Security Best Practices document explains why audience validation is crucial and why passthrough is prohibited.